Claude in Chrome actions can be reviewed by the Claude Code classifier, the model that checks actions in auto mode, even when an allow rule matches them. This review is not confined to auto mode. It can also happen in Manual mode (config value `default`), in `acceptEdits` mode, and in `dontAsk` mode. An allow rule covering a browser action therefore doesn't guarantee that the action skips the classifier in those modes.